Claude for Word is the document add-in in Claude for M365, the set of Claude-powered add-ins that run inside Microsoft 365 apps. It can draft documents, redline them (mark up proposed revisions), and review them. The add-in works with tracked changes and supports comment-driven editing. A user chats with Claude about the open document and requests this work from inside Word.